`credential_limit_exceeded` is an HTTP 400 error code from the Claude API beta reference. It concerns a Bundle, the resource that holds credentials, and means that the Bundle already holds as many credentials as it can. Only a create request returns this code. The matching details type, `BetaCredentialLimitExceededErrorDetails`, looks like this:

```json
{"error_code": "credential_limit_exceeded"}
```